Last time a museum switched the Claude model behind its audio guide scripts, nobody could find the old test cases and the team rebuilt them from memory. A new round of tuning with `/claude-api hillclimb` has just ended, and the eval again lives on one laptop.

At the end of that workflow, an eval and flow directory that aren't already committed get a three-way choice:

1. Commit the eval.
2. Commit the eval plus transcripts.
3. Don't commit.

The options come with fresh file and size counts, since several rounds now exist. Committing the eval is the recommended path. The change going into the pull request is only half the value; the other half is being able to re-baseline, meaning measure a new starting score, on the next model without rebuilding the eval.